An engineer at a weather-alert service already keeps credentials in a secrets manager and replaces them on his own schedule. He wants a Claude credential with no built-in end date so that the two timetables don't collide.

The **Never** expiration option for a Developer API key is meant for this case: keys kept in a secrets manager and rotated by you. He selects it when creating the key in the Claude Console, since expiration can't be changed later. With the Python SDK, he passes the loaded key directly:

```python
client = Anthropic(api_key=key_from_your_secrets_manager)
```

The option may be absent. When an organization has a maximum expiration policy, the Console doesn't offer **Never**, and it caps both presets and custom dates at that maximum. In that case, he picks an allowed date and rotates before it.